**A command hidden in returned data**

Imagine a custom tool that relays text typed by a user or pulled from an outside system, and that text happens to contain an executable command. If a script interprets or runs it, the outcome is code injection. The scenario is possible because such a tool hands back a string with no limit on what it contains, and the execution environment might process it. Validating those results before they are used is the precaution for programmatic tool calling, the Claude API feature that lets Claude invoke user-defined tools from the code execution container (tool version `code_execution_20260120` or later).